The Claude for Financial Advisors disclosure lists activities Anthropic does not perform. It does not make investment decisions, act on behalf of clients or users, or monitor accounts, portfolios, holdings, customers or market activity. It does not exercise discretion or authority over any account or transaction, facilitate or execute transactions, or provide ongoing portfolio management or advisory services. The disclosure also says Anthropic does not consider any person's financial circumstances, investment objectives, risk tolerance, tax status or other personal characteristics when generating outputs.